**Can Claude tell me about things that happened recently, or is it stuck with whatever it already knows?**

It can look things up. Web search is the Claude feature that lets Claude search the internet during a chat and bring back up-to-date information and insights. With it, Claude's knowledge is extended with real-time data, so a decision you make can rest on current information.

Web search works with supported models such as Opus 5.5, Sonnet 5.5, Haiku 5.5 and Fable 5.2. On a Team or Enterprise plan account, an Owner or Primary Owner has to enable it for the workspace before members can use it.